The top-level `system` field of a Claude API request never changes when an orchestration mode is toggled. That mode, a session-level switch for default fan-out to parallel subagents, is turned on and off with mid-conversation system messages, meaning system messages added partway through the conversation. Since the `system` field stays as it was, the cached prefix remains intact. One condition applies: the technique works only on models and platforms that support mid-conversation system messages.